Promissory estoppel is one of the contract templates in the claim-chart skill of Anthropic's claude-for-legal repository. Its baseline comes from Restatement (Second) of Contracts § 90 and lists four elements: a clear and unambiguous promise, reasonable and foreseeable reliance by the promisee, actual reliance to the promisee's detriment, and injustice avoidable only by enforcement of the promise. Like every list in the skill's `element-templates.md`, it is a baseline, and the jurisdiction's pattern jury instruction or statute controls.